**Q: My notes say programmatic tool calling on the Claude API is basically an Opus and Sonnet thing. Still true?**

Your notes are missing three families. On the Claude API, the Messages API offers programmatic tool calling (Claude calling your tools from code in a code execution container) across five model families:

- **Fable, three models:** 5.2, 5.1, 5
- **Mythos, four models:** 5.2, 5.1, 5, Preview
- **Opus, seven models:** 5.6, 5.5, 5, 4.8, 4.7, 4.6, 4.5
- **Sonnet, four models:** 5.6, 5.5, 5, 4.6
- **Haiku, one model:** 5.5

That adds up to 19 Claude models, with Opus as the largest group. These counts are specific to the Claude API, because the other supported platforms list fewer Mythos models. The feature requires the code execution tool at `code_execution_20260120` or later.